Straiker offers real-time security for Claude Enterprise through its integration with the Claude Compliance API, the API that security vendors use to monitor Claude activity. It detects prompt injection, data exfiltration, and agentic misuse across Claude chat and Claude Code. Security teams get unified visibility, enforcement, and forensic investigation across all Claude surfaces in a single platform. As with other Claude Enterprise integrations, only the organization's Primary Owner can enable the Compliance API.